`agentpolicy stop`, the stop command of the openshell-policy reference in anthropics/claude-quickstarts, treats a sandbox in the Error state differently from a healthy one: it deletes it rather than calling `StopSandbox`. The reason lies in how the sandbox runs. The Claude Managed Agents agent runs as the same user as the sandbox's main process, so it can kill that process, and doing so puts the sandbox in Error. OpenShell 0.1.2 then reports success for `StopSandbox` but leaves running whatever the agent started.